**I manage our budget. With Claude's linked billing, I assume I can cap what each connected tool spends and disconnect it whenever I want. Correct?**

Correct on both points. Linked billing on the Claude Platform, introduced in beta on November 17, 2026, bills Claude API usage on third-party platforms to your linked Claude Platform organization, and it gives you controls over that spend. You can set a monthly spend limit for each platform, or set a default limit that applies to each one. Console shows the spend for each linked platform, so you can see where your API spend goes. You can also unlink a platform at any time, directly from Console.